**`Host` and `Origin` refusals on a protected MCP server**

The `Host` and `Origin` headers are checked by a Model Context Protocol (MCP) server that is configured with accepted hosts and browser origins. If every token gets a `403` and the response has no `insufficient_scope` error, one of these headers might have been refused. The status for a refused `Host` depends on the stack: the MCP Python SDK answers `421`, and ASP.NET Core, used for C# servers, answers `400`.